`web_search_20250305` is the earlier version of the Claude API's server-side web search tool, and it remains available. It lacks dynamic filtering, the feature in which Claude writes and executes code to filter search results before they reach the context window. That feature is supported by `web_search_20260209` and later versions, on Claude 4.6 and later models, Fable and Mythos included.